A secondhand bookshop chain classifies its new stock once a week with a homemade queue that sends one request per title. It also keeps a hard-coded list of model names that goes stale. The developer works on Microsoft Foundry and wants Claude Platform to take over both chores.

Message Batches covers the bulk job, and the Models API covers model listing. Microsoft Foundry supports neither, and the same is true of Amazon Bedrock and Google Cloud Vertex AI. Both endpoints are generally available (GA) on the first-party Claude API and on Claude Platform on AWS, which Anthropic operates.

To retire the queue and the list, the developer moves these calls to one of those two platforms. The `inference_geo` parameter, which handles data residency, has the same reach: GA on the Claude API and Claude Platform on AWS, and unsupported on Bedrock, Vertex AI and Foundry.